The runtime block of a conversational or Outcome agent in Claude Managed Agents executes on every invocation. It loads the saved IDs, then creates a session (Python):

```python
sessions.create(agent=AGENT_ID, environment_id=ENV_ID,
    async_tools={"type": "enabled"}, resources=[...], vault_ids=[...])
```

Next it prints `https://platform.claude.com/workspaces/default/agents/sessions/{session.id}`, with the workspace slug replacing `default`, so the user can watch live. A smoke test follows if needed. Finally it opens the stream, sends the kickoff and loops. An unguarded `agents.create()` here would make a new agent per run, the #1 anti-pattern, so single scripts wrap creation in `if not os.getenv("AGENT_ID"):`.